Thinking content can be redacted from a Claude Messages API response while a signature still comes back to keep multi-turn conversations continuous. The value for that is `"omitted"`; its counterpart, `"summarized"`, returns thinking normally. Both go in the `display` field of the `thinking` parameter, available when the thinking type is `adaptive` or `enabled`:

```json
{"thinking": {"type": "adaptive", "display": "omitted"}}
```

If `display` is left out, the model being called determines which behavior applies.